Finding out which developers' copies of Claude Code have downloaded the Enterprise Admin Console settings takes one switch, and an administrator should know its side effect first: once it's on, Claude Desktop apps in the organization also send Anthropic their session counts, token counts, and estimated-cost counts. To turn it on, open **Organization settings**, go to **Desktop 3P**, choose the **Telemetry & updates** page, and enable **Report desktop usage to this organization**.